The `/validate-data` command in Anthropic's Data Analyst plugin takes an analysis to review, and it comes with three example uses. One reviews a quarterly revenue analysis before it goes to an exec team, one checks a Q4-versus-Q3 churn comparison in which Q4 has a shorter measurement window, and one checks the logic of a conversion-funnel SQL query along with its results.

```
/validate-data Review this quarterly revenue analysis before I send it to the exec team: [analysis]
```

```
/validate-data Check my churn analysis -- I'm comparing Q4 churn rates to Q3 but Q4 has a shorter measurement window
```

```
/validate-data Here's a SQL query and its results for our conversion funnel. Does the logic look right? [query + results]
```